Mechanics and hobbyists swap tips on a car-repair forum, where a scheduled Python job screens the day's posts in one Claude API request to `claude-haiku-4-5-20251001`. The developer now holds a `response` object and has started writing a regular expression to dig the verdict out of it.

Anthropic's batch content moderation code needs only two lines. It picks the first block in `response.content` whose type is `"text"` and passes that block's `.text` directly to `json.loads`:

```python
text_block = next(block for block in response.content if block.type == "text")
assessment = json.loads(text_block.text)
```

There is no cleanup step between the two lines, so the prompt has to ask for bare JSON. It says "Respond with ONLY a JSON object, using the format below" and also "Do not include markdown formatting or code fences in your response."